When an AI system's provider is based outside the EU, two roles can arise under the EU AI Act: the party that brings the system into the EU is its importer, and an EU-established party acting for that provider is its authorized representative. A party that makes a system available on the EU market while being neither provider nor importer counts as a distributor. These tests, which a lawyer is expected to verify against the current Act, are used by ai-inventory, a skill in the ai-governance-legal plugin of Anthropic's claude-for-legal GitHub repository.